**Q: What does `contact_center:read:engagement:admin` actually let me call in Zoom Contact Center, and what do I need for starting or listing engagements?**

In the granular scopes reference that comes with the Zoom plugin in Anthropic's knowledge-work-plugins repository, that OAuth scope covers three endpoints: getting an engagement, getting its events, and getting its survey. Other operations have their own scopes. Starting an engagement needs `contact_center:write:engagement:admin`, and updating one needs `contact_center:update:engagement:admin`. Listing engagements is mapped to `contact_center:read:list_engagements:admin`, a separate scope from the general engagement read scope.